By default, Claude Platform's web fetch tool accepts links from user messages, client-side tool results, and prior web search or web fetch results. A developer can tighten this by disabling an origin or trusting only certain tools. The three origins correspond to the keys `user_input`, `client_tool_results` and `server_tool_results`, all of which start at `{"type": "all"}`. They go inside the optional `url_sources` parameter, available on `web_fetch_20260318`, `web_fetch_20260309`, `web_fetch_20260209` and `web_fetch_20250910`.

```json
{
  "type": "web_fetch_20260318",
  "name": "web_fetch",
  "url_sources": {
    "user_input": { "type": "none" }
  }
}
```